**Q: I remember routines in Claude Desktop's Code tab having their own daily allowance of included runs. I can't find the counter anymore. How many do I have left today?**

That separate allowance was dropped. Claude Desktop v1.14271.0, released 2026-06-18, changed Code routines so that they count against your regular usage limits instead of a separate daily included-run limit. The included-runs indicator that you are looking for was removed in the same release, which explains why the counter is missing.

After that change there was no routine-specific daily number to track. A routine run drew on the same usage limits as the rest of your activity, so your regular limits became the ones that matter for routines.